Getting projects out of the closed Claude Science desktop app means uploading a copy of them, which leaves the local originals untouched. Start at the machine that ran the app and fully quit it, because shutting the window alone doesn't count. Sign in to Claude with the account and organization that should receive the work. The upload happens at claude.ai/move-claude-science, where you point to the **orgs** folder within your Claude Science folder, pick projects, and look over what accompanies them. Team and Enterprise members may need admin permission beforehand.